# Reference card: the URL policy hook in the browser toolset

**Applies to:** the browser toolset class, in beta in the Anthropic Python and TypeScript SDKs. The toolset passes Claude's browser calls to a driver, the class you supply to operate the browser.

**Purpose.** A URL policy is your function for refusing `navigate` URLs that the task doesn't need. If you supply none, the SDK checks no URL, and the Claude API doesn't filter the URLs Claude opens either.

| Item | Python | TypeScript |
|---|---|---|
| Option name | `url_policy` | `urlPolicy` |
| Signature | `def url_policy(context: BetaURLContext, url: str) -> None` | `function urlPolicy(ctx: BetaURLContext, url: string): void` |
| `ToolError` import | `anthropic.tools` | `@anthropic-ai/sdk/helpers/beta/toolsets` |
| `BetaURLContext` import | `anthropic.tools.browser` | `@anthropic-ai/sdk/helpers/beta/toolsets` (a type) |
| Wiring | `MyBrowser(backend, url_policy=url_policy)` | `new MyBrowser(backend, { urlPolicy })` |
| Refusal | Raise `ToolError` | Throw `ToolError` |

In the wiring row, `MyBrowser` stands for your driver class and `backend` for the object it uses to control the browser.

**Timing.** The SDK calls the policy before your driver's `navigate`. The arguments are the call's context and the URL in the form Claude wrote it.

**Outcomes.** Returning nothing allows the URL. A `ToolError` stops `navigate` from running, and Claude reads the error's message, for example `blocked: {url} is not on an allowed host` with the URL filled in.

**Calls that skip the policy.** The values `"back"`, `"forward"`, and `"reload"` reach `navigate` without a policy call. No member other than `navigate` triggers the policy.

**Limit.** The policy sees only the URL in each `navigate` call. It isn't a network control.